**Forum thread: "My code never names an API version. Is there one?"**

*Question.* I call Claude from a .NET console app with the Anthropic C# SDK, the `Anthropic` NuGet package. This is the whole call, and nothing in it mentions an API version. Does the request go out without one?

```csharp
using Anthropic;
using Anthropic.Models.Messages;

AnthropicClient client = new();

MessageCreateParams parameters = new()
{
    MaxTokens = 1024,
    Messages = [new UserMessageParam { Content = "Hello, Claude" }],
    Model = Model.ClaudeOpus5_6,
};

var message = await client.Messages.Create(parameters);
```

*Accepted answer.* It has one. Every request to the Claude API uses an API version, and yours is no exception. For calls made through the C# SDK, the deciding factor is the major version of the package you installed, meaning the first number in a release such as 13.0.0. A major version is paired with the API version that was current on the day that major version shipped.

*Follow-up from the asker.* So if a newer API version appears while my app is deployed, do I get switched over?

*Reply.* You don't. As long as the project remains on the same major version of `Anthropic`, its requests continue with the API version from that major's release. You reach a new API version by upgrading to a new major version of the package.

*Comment from another reader.* A concrete marker helps here: `2026-10-21` is an API version, and 13.0.0 is the earliest SDK release that uses it. If your installed major number is lower than 13, the snippet above runs against whichever API version was current when that older major was released.